**Why does Claude Sonnet 5.6 still send some between-tool remarks as text?**

*I thought a model that supports progress updates moved all of its narration into `thinking` blocks, yet I keep getting short `text` blocks too. Is that a bug?*

No, it's expected. Progress updates (in beta on the Claude API) are notes Claude writes ahead of a tool call, delivered as `thinking` blocks. Three models split their notes by length: Claude Opus 5.6, Claude Sonnet 5.6 and Claude Sonnet 5.5. On these, a note that runs longer than a sentence or two becomes a progress update, and a shorter remark remains a `text` block. An interface that displays the agent's narration on these models should read from both block types.